Priya is a contract data analyst who spent six months building against the Anthropic API through a client's Console organization. Now that the contract is over, she wants her own login gone, and she isn't sure whom to ask.

For an individual account inside an organization, deletion goes through the people responsible for that account. A Claude for Work, Claude for Enterprise or Console user needs to contact the account's Primary Owner, an Owner, or the account manager and ask to have the account deleted. Priya therefore writes to the client's Primary Owner with her request.

This route covers Anthropic's commercial products. Consumer accounts on Claude Free, Pro or Max fall under separate guidance, and that includes cases where those accounts use Claude Code.